**How to score resumes on the work, following the hiring-screener skill**

These steps follow the method that the hiring-screener skill, part of Anthropic's small-business plugin, sets for Claude when ranking applicants against a rubric, a weighted set of job criteria. They guard against the "prestige proxy," the skill's term for signals such as school name, resume polish and inflated job titles. Those signals track money and schooling much more closely than competence, and the skill observes that in the trades especially the strongest candidate often submits the worst-looking document.

1. **Remove identity and presentation.** Strip names, schools and formatting from every resume before any scoring starts.
2. **Compare described work with the criteria.** Do not rank a tidy two-page resume from a well-known company above a one-page list from a small shop without looking at what each person actually did.
3. **Quote evidence for each score.** Every criterion that receives points should carry the text that supports it.
4. **Use a dash where evidence is absent.** Under the skill's `rubric.md`, the weight of an unevidenced criterion comes out of both the points earned and the weight assessed.
5. **Show the arithmetic.** In the skill's sample, points earned are 35 + 25 + (20 × 2/3) = 73.3. Two dashed criteria remove 20 of weight, leaving 80 assessed, and 73.3 of 80 gives a score of 92 that the owner can reproduce.
6. **Restore identity last.** Bring names back only after the ranking is complete.